**Can Claude actually tell us whether to sign with a new vendor, or does it just summarize their paperwork?**

It can give you a recommendation. Vendor risk review is a Claude Cowork use case aimed at operations teams, and it's estimated at about 10 minutes. Claude reads the vendor's documents, such as a SOC 2 report, the security questionnaire responses, the data processing agreement (DPA) and the master services agreement (MSA), and scores them against your company's own risk framework. The result is a review memo with a go or no-go on the vendor, together with the mitigations that are required and an owner for each one.